`advisor_tool_result_error` appears inside a successful Messages API response, never as a failed request. It is the `type` of an `advisor_tool_result` block's `content` when the beta advisor tool could not get guidance from the advisor model, and an `error_code` field beside it gives the reason. The executor model, which is carrying out the task, receives the error and proceeds without further advice.

```json
{
  "type": "advisor_tool_result",
  "tool_use_id": "srvtoolu_abc123",
  "content": {
    "type": "advisor_tool_result_error",
    "error_code": "overloaded"
  }
}
```